At a regional law office, the person responsible for staff training is preparing the next simulation in Phished. He needs a template for it, a page to go with it, and email styling for the firm, and he asks whether that material can be built from Claude.

Four tools in the Phished connector for Claude cover simulation and branding content in a Phished tenant, which is the organization's own Phished environment:

- `create-simulation-template` creates a simulation template.
- `create-landing-page` creates a landing page.
- `create-email-branding-template` creates an email branding template.
- `create-button-response` creates a button response.

The first three match his list directly, and the fourth is there if he also needs a button response. The connector appears in the Claude Marketplace on claude.com and works through the Phished MCP server, which, by Phished's description, connects directly to the tenant and exposes all endpoints in the Phished API.